Users of a support tool built on Claude Managed Agents might notice that a reply appears all at once after a pause. That is the default: the stream withholds assistant text until the model request is done, then emits it as a buffered `agent.message`. The opt-in feature that fills the pause with text as it is generated is called live previews. A backend job that only stores finished answers can disregard preview events entirely and lose nothing, because authority always rests with the buffered `agent.message` event.